Suppose the Compliance API's Activity Feed shows that a Claude Enterprise chat's tags changed, and you want to know which key, such as `cost_code`, was involved. The `claude_chat_tags_updated` entry gives neither key text nor values, just identifiers beginning with `tkey_`. Turn an identifier into readable text by fetching the tag key by that ID. The credential for this call is an Enterprise Admin API key, and the scope it needs is `read:project_tags`.